A small recording studio wants Claude to prepare sessions in its desktop audio editor. The chores are physical ones: drag a fader and let go at the right spot, keep a modifier key pressed, move down a long track list, select a whole line of text, and pause while a plugin loads.

The `computer_20250124` version of the computer use tool, released on February 24, 2025, added command options that map onto these chores. The new options included:

- `left_mouse_down` and `left_mouse_up`, for pressing and releasing on the fader
- `hold_key`, for the modifier key
- `scroll`, for the track list
- `triple_click`, for selecting the text
- `wait`, for the loading plugin

This tool version required the `computer-use-2025-01-24` beta header, so the studio's developer had to send that header with requests that used `computer_20250124`.